Mei runs several side projects at once, and one of them already listens on port 8787. The finance chat demo she just installed wants the same port.

The copilot-kit-ag-ui quickstart in anthropics/claude-quickstarts runs two dev servers: the Express server on :8787 and the Vite web app on :5173. To move the server, she sets `PORT`. In dev there is a second edit: the proxy target in `web/vite.config.ts` points at :8787, so she updates it to match the new port.

A clash on the web side behaves differently. Vite, the frontend dev server, picks the next free port on its own. The printed URL then changes, so Mei opens the address shown in the terminal instead of http://localhost:5173.